**My session on self-hosted Claude Managed Agents ended right after a huge document came in. Could the document be the cause?**

Yes, it could. On a self-hosted Claude Managed Agents server, large documents and large search results can end the session. The measure that counts is the model's context window, so keep each document and search result small enough to fit in it.

Other oversized content is handled differently. Long text in a custom tool result is cut without warning, and an MCP tool result over 8 MiB is refused with an error that the model reads. An oversized document or search result can cost you the session itself.